After an acquisition, a retailer's platform engineer wants sign-outs and device enrollments from the acquired brand's staff in his monitoring tool. He plans to verify their email domain this afternoon, since the Compliance API Activity Feed records these account-level activities only for verified domains.

He should first check whether the parent organization requires single sign-on (SSO). If it does, a newly verified domain inherits that requirement for the same products. Every person with an address on the domain must then sign in with SSO, whether or not they are a member. People missing from the retailer's identity provider lose the ability to sign in.

The safe order is to set up the brand's people in the identity provider and then verify the domain. Recording starts at verification, with no backfill.